**Same Claude API key works from my server script but fails from my single-page app with a 401 about CORS. Which header or fetch option am I missing?**

None. A 401 whose message begins `CORS requests are not allowed for this Organization` can't be fixed by any change to the browser request, and it says nothing bad about your key. Browsers add an `Origin` header to the request, and a setting on your organization or workspace blocks requests sent directly from a browser. That setting is why the app fails while the script succeeds with the same credential.

Move the call to your own back end: the single-page app sends its request to your server, and your server calls the Claude API.